Lower effort is the fix for basic requests that start slowly or cost more than expected on Claude Fable 5.2. Effort sets how much the model thinks, and at `high`, `xhigh`, and `max` it thinks before almost every reply. Even a greeting gets this treatment. Since `high` is the default for Claude Fable 5.2 on the Claude API, easy turns can pick up that delay and expense. Run those turns at a lower level.